Inner TLS runs inside the plaintext WebSocket stream of an MCP tunnel on Claude Platform (research preview). It is a second TLS handshake whose endpoints are Anthropic's back end and your proxy, the routing component in your network. The proxy presents a server certificate whose private key is held only by you, so the transport provider cannot read request or response payloads. The tunnel edge (Cloudflare's servers) and cloudflared (the connector) handle ciphertext only. Inner TLS terminates at the proxy, which makes it the first place inside your network where MCP request payloads are readable.